**When a Claude Tag Bundle has no room for another credential**

Each Bundle in Claude Tag has a cap on how many credentials it can hold. Once a Bundle reaches that cap, you need to free a slot by deleting a credential first, or put the new credential in a different Bundle. The Claude Tag API (beta, Claude Enterprise organizations only) reports a full Bundle with status `400` and the text "the bundle holds as many credentials as it can". The value to look for in `error.details.error_code` is `credential_limit_exceeded`.